**A complete curl command for listing agent versions on Bedrock**

*Question:* Just want something I can paste. Full curl to list versions of a Claude Managed Agents agent on Amazon Bedrock?

*Answer:* This command calls the beta List Agent Versions endpoint:

```bash
curl https://bedrock.$AWS_REGION.amazonaws.com/anthropic/v1/agents/$AGENT_ID/versions \
    -H 'anthropic-version: 2026-10-21' \
    -H 'anthropic-beta: managed-agents-2026-04-01' \
    --aws-sigv4 "aws:amz:$AWS_REGION:bedrock" \
    --user "$AWS_ACCESS_KEY_ID:$AWS_SECRET_ACCESS_KEY" \
    -H "x-amz-security-token: $AWS_SESSION_TOKEN"
```

Set five shell variables first: `AWS_REGION`, `AGENT_ID`, `AWS_ACCESS_KEY_ID`, `AWS_SECRET_ACCESS_KEY` and `AWS_SESSION_TOKEN`. The request is a GET signed with AWS SigV4. A 200 response holds the versions in `data`. Because the command sets no `limit`, a page contains at most the default of 20 results.